Ahead of a board meeting, the CFO of a sporting goods retailer wants an honest two-column slide: what new technology could bring in, and what could go wrong. Anthropic's Enterprise AI Transformation Guide for Retail says leaders must understand both sides, and it supplies entries for each. On the opportunity side, it says AI offers significant productivity gains, inventory efficiency improvements that reduce markdowns, personalized customer experiences that increase conversion and lifetime value, and operational efficiency across customer service and content creation. On the challenge side, the guide names four items: the complexity of integrating technology across fragmented systems, customer privacy considerations, maintaining brand voice and quality standards, and building AI capabilities in organizations that lack deep technical expertise.